`ICustomizedUIMgr` is the Level 1 service for Custom UI Mode in the Zoom Windows Meeting SDK. Three Level 2 objects appear beneath it in the Zoom plugin's singleton hierarchy guide, a document in Anthropic's knowledge-work-plugins repository: `ICustomizedVideoContainer`, `ICustomizedShareRender` and `ICustomizedImmersiveContainer`. The guide annotates each of the three as "factory-created", a label that it gives to no other interface in the SDK's tree.